**Fixed sample passages for checking citation handling**

To verify code that parses citations, it helps to control exactly which passages the model sees. Write two or three sample passages by hand, give each a `source` and `title`, enable citations on all of them, and send them to `claude-opus-5-6` with a question in one user message. You then know which index belongs to which passage when reading the response. The Claude Messages API supports this through top-level `search_result` blocks, and testing and development is one of the uses they serve.